**Q: I found Claude for Manufacturing in Anthropic's GitHub and assumed it's a supported product I can file bugs against. Is it?**

No. Claude for Manufacturing is a plugin in the anthropics/claude-plugins-official repository, and its README calls it a reference implementation. The README says it is not actively maintained or monitored, that it is not accepting contributions, and that issues and pull requests may not receive a response. It is provided AS IS, without warranty.

The plugin contains twelve skills for plant work, such as quoting make-to-order jobs, writing nonconformances and 8Ds, diagnosing breakdowns and reporting the morning numbers. According to the README, eleven of the twelve skills still work with no connectors, running from scheduled exports such as a folder of CSVs.